`mongodb-search-and-ai` is a skill in the MongoDB Atlas (Managed MCP) plugin for Claude that covers search in MongoDB. It spans three kinds: Atlas Search, which is full-text; Vector Search, which is semantic; and Hybrid Search. According to its description, the skill should be used for any question about MongoDB search, open-ended ones included.